To have the final say each time Claude creates a Drive file or shares one it made, review your settings first and request the change afterward. Three places matter: the message box's **Permission mode** if it has one, the connector's **Tool permissions**, and the approval mode of any scheduled task that uses Drive. Searching and reading work differently. Claude does both without a prompt by default as soon as the Google Drive connector is connected.